Application developers at a tile and flooring wholesaler can deploy pods but cannot see how the control plane was configured. One of them, building an estimate-writing tool, wants to know whether the kubeadm cluster is ready to let pods sign in to the Claude API with cluster-issued tokens.

Workload Identity Federation (WIF) on Kubernetes has one cluster prerequisite of this kind: the `--service-account-issuer` flag must be configured on the API server, kube-apiserver. Most distributions set the flag by default, so there is often nothing to change. On kubeadm clusters the value is typically:

```
https://kubernetes.default.svc.cluster.local
```

That value is typical rather than guaranteed, so it should be checked. A developer with no direct access to the API server configuration can ask the platform team to confirm what `--service-account-issuer` is set to before registering the cluster as a federation issuer with Anthropic.